Fifteen of 45 replies per session, plus every one of the 3 conversation summaries, came from prompts larger than 100,000 tokens in an Anthropic test of Claude Haiku 5.5 on the Messages API. On this model, prompts of that size fall under long context prices. Each user turn in those sessions brought 10,000 new tokens, and summarization waited until the prompt was well beyond the pricing boundary. The setting responsible was the trigger for compaction at a token threshold, left at its 150,000-token default.